# Decision guide: does this change need a new CVP application?

Anthropic's Cyber Verification Program (CVP) grants verified security professionals one of three access tiers (Defense Access, Red Team Access, Specialized Access) that adjust Claude's cyber safeguards. Adding people or cloud accounts to an approved organization is admin work, while a wrong organization or an unsuccessful application calls for applying again.

| Situation | New application? | What to do |
| --- | --- | --- |
| More people need access | No | An admin adds them to the Claude Console workspace or the Claude Enterprise custom role that has the program. |
| You want to use another cloud account | No | Link it to the same Anthropic organization in the Verification Portal. |
| Approval went to the wrong organization | Yes, or get help | Apply again from the organization where you will use CVP, or ask your account team for help. |
| Your application was not approved | Yes | Reapply after seven days. |

**Conditions on adding people.** The number of people cannot go past your tier's limit, and each person added must meet that tier's security requirements. Red Team Access and Specialized Access carry a further restriction: only members of the team named in the application qualify.

**Conditions on adding cloud accounts.** Linking alone is not enough on Amazon Bedrock or Google Cloud Agent Platform. On those two platforms you must also turn on your tier for the newly linked account. CVP on Bedrock is for now available only to organizations with a data retention exemption for Claude Fable or Claude Mythos models that covers CVP, and your account team can confirm whether yours does.